**Incident note: the stop script that reported a false failure**

*What happened.* An operator ran our Go script to stop a Claude Message Batch, a group of Messages API requests processed asynchronously. The script printed "cancel failed" even though the API call had returned no error.

*Cause.* The script compared the returned batch's `ProcessingStatus` with `"canceled"`. After a successful `client.Messages.Batches.Cancel` call, the batch object that comes back has the status `"canceling"`. The comparison was false, so the script took its failure branch.

*Fix.* Success is now judged by the error value, and the status is only logged:

```go
canceled, err := client.Messages.Batches.Cancel(ctx, batchID, anthropic.MessageBatchCancelParams{})
if err != nil {
    log.Fatal(err)
}
fmt.Println(canceled.ProcessingStatus) // "canceling"
```

The third argument stays even though it holds nothing. In the Claude Go SDK, `Cancel` takes the context, the batch ID and an `anthropic.MessageBatchCancelParams{}` struct, and a call with only the first two arguments doesn't match the method.

*Second finding.* The script looks up batch IDs with `client.Messages.Batches.ListAutoPaging`, the service's method for iterating over existing batches. It sits beside `New`, `Get`, `ResultsStreaming` and `Cancel`. The author had checked errors for the cancellation and nowhere else. The two methods report problems differently: `Cancel` hands back an `err` to test immediately, and `ListAutoPaging` reports failure through `iter.Err()` when iteration is over. We added this after the listing loop:

```go
if err := iter.Err(); err != nil {
    log.Fatal(err)
}
```

*Follow-up.* Reviewers of batch scripts now look for three things: the empty params struct on `Cancel`, no test for `"canceled"` on its return value, and an `iter.Err()` check after every listing loop.